**New to this. When I create a subagent in the Claude Agent SDK for Python, what do I fill in, and how is the description different from the prompt?**

A subagent can be defined with `AgentDefinition(description=..., prompt=..., tools=[...])`. The `description` says what the subagent does and when to use it. The `prompt` holds the instructions that the subagent itself follows, and `tools` lists its tools.

```python
from claude_agent_sdk import AgentDefinition

escalator = AgentDefinition(
    description="Escalates over-limit expenses to a manager. Use when the submitted amount exceeds the policy limit for its category.",
    prompt="You escalate over-limit expenses. Draft a one-line note to the manager: include the amount, the category, and how far over the limit it is.",
    tools=["mcp__expense__check_policy"],
)
```

In this example, the description's second sentence states the trigger condition, while the prompt describes the output. `mcp__expense__check_policy` names the `check_policy` tool on an MCP server registered as `expense`.